**Q: I'm new to Claude Code. When it shows a server error, is that always Anthropic's fault, or could it be my setup?**

Most server errors come from the inference provider, meaning the service that produces the model's responses. On the Anthropic API that is Anthropic's service. On Amazon Bedrock, Google Cloud's Agent Platform, Microsoft Foundry, or a custom gateway, it is the service behind that provider's endpoint.

Two errors can also have causes on your side: "Auto mode cannot determine the safety of an action" and "Agent terminated early due to an API error". Examples include an Amazon Bedrock account that can't invoke the classifier model, or a subagent that hit a usage limit. With those two, check your own account and limits as well.